**Q: My company gave me a Claude Enterprise account, and I've been using Claude Code through our Console org until now. What do I actually type to switch over?**

First remove any leftover Console credentials, such as `ANTHROPIC_API_KEY`, `ANTHROPIC_AUTH_TOKEN` or an `apiKeyHelper` setting, because they override the new login. Then start Claude Code in the terminal and change the authentication method:

```
claude
/login
```

Pick "Claude account with subscription" as the login method. When asked for an organization, choose the Claude Enterprise one, not the Console org and not a personal account. Authorize, go back to the terminal, and run:

```
/status
```

The switch is confirmed when `/status` shows your Enterprise organization.